**Q: Does the `template_source` field decide which protocol template gets loaded in the clinical-trial-protocol skill?**

No, that job belongs to a different field. In Anthropic's clinical-trial-protocol skill (life-sciences repository), `waypoints/intervention_metadata.json` holds both `protocol_template` and `template_source`. The `protocol_template` field stores the path to the protocol template, which can be `assets/[name].md` or a path the user provided, and Claude reads the file at that path. The `template_source` field only records whether the template is `"directory"` or `"user_provided"`, and it is used for logging and debugging only.